The Synthflow connector, according to its listing in the Claude marketplace, brings a user's Synthflow workspace into their AI assistant. Synthflow is a service for AI voice agents that make and take phone calls. Once the workspace is connected, the listing says, the user can create and configure voice agents and manage their actions. The user can also organize knowledge bases, phone numbers and contacts, review calls and analytics, and run agent simulations.